**Q: A coworker told me Anthropic's prompt engineering tutorial also came in a spreadsheet version, and that the README actually preferred it. True?**

Your coworker is right on both counts. Anthropic's Prompt Engineering Interactive Tutorial, from the GitHub repository anthropics/prompt-eng-interactive-tutorial, also exists on Google Sheets, where it uses Anthropic's Claude for Sheets extension. The README links to it and says, "We recommend using that version as it is more user friendly." That recommendation belongs to a tutorial that is now unmaintained. A notice at the top of the README explains that it was written for models that have been retired, and it directs readers to "Prompting best practices" and Claude Academy.